**Decision guide: which MCP source fits a self-hosted runner?**

Claude Code sessions in a self-hosted environment (public beta, Team and Enterprise plans) can load MCP servers from several places besides the runner host's `.claude.json`. Choose by how much control you want.

**You want exclusive control.** Install the enterprise-scope managed MCP file at `/etc/claude-code/managed-mcp.json` on Linux or `/Library/Application Support/ClaudeCode/managed-mcp.json` on macOS. Claude Code then skips the servers Anthropic's control plane delivers, claude.ai connectors included, apart from a few exceptions. The skipped servers appear in a warning on the session child's stderr, which the runner records at the `debug` log level.

**You want to add servers and still let others load.** Use the `managedMcpServers` key in managed settings on the runner host. It provides HTTP and SSE servers and requires Claude Code v2.1.259 or later. The settings schema has no top-level `mcpServers` field.

**The servers belong to one repository.** Commit `<repo>/.mcp.json`. Outside a project thread, its servers are auto-approved in cloud sessions, and a session with several repositories loads at most one repository's file. Under `--trust-workspace false`, sessions skip these servers unless uncommitted settings approve them, such as `enabledMcpjsonServers` in the host's `~/.claude/settings.json` (v2.1.319 or later).

**You already use a wrapper script**, the executable the runner starts in place of the Claude Code binary. Append the flag after `"$@"`:

```bash
exec "$CLAUDE_RUNNER_CLAUDE_BIN" "$@" --mcp-config /etc/claude/mcp.json
```

Pass the full environment to the child, as `exec` does, so these servers keep running through mid-session updates to the delivered servers. Before v2.1.299, the file's stdio, HTTP, and SSE servers shut down at the first such update that didn't name them.